**`body` on peer messages before Claude Code v2.1.299**

`body`, the field of a `peer` origin that holds the text between a message's `<cross-session-message>` or `<agent-message>` tags, can be incomplete before Claude Code v2.1.299. In those versions, a merged turn's `body` contains only the first message. A TypeScript Agent SDK app running an earlier version should therefore skip `body` for every peer message (one from a teammate, a subagent or another Claude Code session) and render the text in `message.content` as plain text, with its tags and any notes.